**Q: I think I found a real vulnerability in Anthropic's k12-teacher-skills repo on GitHub. Where do I send it?**

Send it through HackerOne. The security policy (SECURITY.md) of anthropics/k12-teacher-skills, the repository holding the agent skills included with Claude for Teachers, says that Anthropic's security program is managed on HackerOne. It asks that any validated vulnerability in the project's functionality be reported through the HackerOne submission form at this address:

https://hackerone.com/4f1f16ba-10d3-4d09-9ecc-c721aad90f24/embedded_submissions/new

The request is worded for a "validated" vulnerability, so confirm the problem before you file it. Anthropic maintains the repository, and its policy names that form as the route for these reports.